**Can Claude make every legal summary follow the same layout?**

Yes. Claude can generate structured summaries that follow a format you settle on beforehand, so each legal document comes back in the same shape. Legal professionals can then pick up the key points of many different documents quickly.

Standardized summaries bring three benefits. They are easier to read, they make it simpler to compare one document with another, and they improve overall comprehension. The gain is especially noticeable when the originals are written in complex legal language or full of technical jargon. If comparing contracts side by side is your goal, that need is itself a good reason to use Claude for legal summarization.